Google Ads and Meta Ads Skills, the Claude marketplace plugin by PaidSync.ai, includes a connector named Paidsync together with a set of skills. The skills shown in its listing are ad-budget-pacing, ad-copy-writer, ad-waste-finder, ads-drop-diagnosis, ads-results-recap and agency-weekly-check. Between them they deal with budget projections, ad copy, wasted money, falling results, results recaps and the triage of client accounts.